**Building an MCP App without a coding agent**

A developer with no AI coding agent, or one who would rather learn what each piece does, can still build an MCP App, which is an interactive UI built from Model Context Protocol tools and resources. The work goes in order. The files and folders are laid out first, the npm packages are installed next, and the configuration files (`package.json`, `tsconfig.json`, `vite.config.ts`) are written after that. The server and the UI are implemented last. This route is called manual setup, and it is the alternative to the faster agent route based on the `create-mcp-app` skill.